Someone looking for lessons on the web search tool, the text edit tool, the batch tool or tools for structured data will find all four in a single Claude Academy module. The same module explains tool functions and schemas, message block handling, sending tool results, multi-turn conversations with tools, and the use of multiple tools. It is "Tool use with Claude", part of the course "Claude with Google Cloud's Vertex AI".